**Glossary: access and data terms for dreams in Claude Managed Agents**

**Dream.** An asynchronous job, in research preview on the Claude API, in which Claude reads a memory store and past sessions and writes a new memory store with duplicates merged, stale entries replaced and new insights surfaced.

**Beta header.** The opt-in mechanism on Claude Platform for experimental features and new model capabilities that have not yet joined the standard API. The one that dream endpoints require is `dreaming-2026-04-21`.

**Session.** A stateful Managed Agents resource. Its transcript does not go away when the work ends: it persists until the developer deletes it. Dreams take 1 to 100 sessions as input and never delete or modify them.

**Zero data retention (ZDR).** A data handling status for which dreams are not eligible. One exception exists, covered in the next entry.

**Legacy ZDR.** The arrangement named in that exception. Self-hosted Managed Agents under Legacy ZDR are the only case outside the general ineligibility.

**HIPAA eligibility.** Dreams do not have it. The same is true of all Managed Agents sub-features, and the Legacy ZDR exception concerns ZDR only.

**Applicable endpoints.** The paths to which these data handling terms apply, three in total: `/v1/agents`, `/v1/sessions` and `/v1/environments`. For each of them, HIPAA eligibility is absent, and ZDR eligibility is absent unless the deployment is self-hosted Managed Agents under Legacy ZDR.